**Retrospective: the review session that ran out of thread slots**

*Context.* An engineering team ran a multiagent session on Claude Managed Agents (beta, header `managed-agents-2026-04-01`). A coordinator agent delegated to two agents on its roster, the list of agents it may spawn: a concurrency reviewer and a test writer. Each spawned subagent works in a child thread with its own conversation history.

*What happened.* For every code change, the coordinator started three fresh reviewers and one fresh test writer. Six changes produced 24 child threads. The seventh change needed four more, and a session allows 25 at most.

*What was ruled out.* The roster was the first suspect, since it has a ceiling too. That ceiling is 20 entries, of which only one may be `self`, and this roster used two. It counts listed agents and says nothing about usage, so spawning one reviewer definition eighteen times was legitimate. The remaining structural limit, delegation only one level deep, was also respected.

*Cause.* The team had assumed that a thread frees its slot after delivering a report. It does not: an idle thread occupies one of the 25 places just as a working one does.

*Changes made.*

1. Finished threads are now archived, which is what a long session must do before it can spawn further subagents.
2. Large changes go to a dynamic workflow run, which copes with many-piece work better than a roster. Workflows are enabled by default on the `multiagent_20261001` type and are meant for jobs such as repeating one step across many items. The coordinator's `system` prompt gained a line stating when to start a run, and the session was given a budget, as sessions with workflows on should be.